**Managing Claude Desktop across a mixed fleet**

An endpoint team at a retailer supports Macs for marketing, Windows PCs for finance and a few Ubuntu workstations. They want the coding part of the Claude app switched off for non-engineers and some say over when the app updates. So far they have been emailing instructions to staff.

Device management policies for Claude Desktop handle this centrally, through each platform's usual channel:

- **macOS**: MDM, through the `com.anthropic.claudefordesktop` preference domain, with tools like Jamf or Kandji
- **Windows**: group policy, through the registry at `SOFTWARE\Policies\Claude`
- **Linux** (where the app is in beta): a root-owned policy file at `/etc/claude-desktop/managed-settings.json`

The available policies include enabling or disabling the Claude Code feature, which appears in the app as the Code tab. Auto-update control is offered on macOS and Windows, so the team can manage updates on the Macs and PCs.